**Q: We had a billing failure on a Claude Managed Agents session, and the stop reason came back as `retries_exhausted`. Why that label? And are my workflow runs dead now?**

The label is broader than its name suggests. In the Managed Agents beta, a `session.status_idle` with stop reason `retries_exhausted` says that the agent's turn failed on an error. It covers two cases: retries ran out, or the error can't be retried at all. A billing failure is an example of the second case.

Don't assume that your runs are over. A workflow run, the background execution of a program the agent wrote, might still be running when this idle arrives. Only `workflow_run.status_ended` tells you that a run has ended.